The computer use and browser use toolsets on the Claude API handle oversized images differently from ordinary image input. A screenshot or zoom image returned to these toolsets in a `tool_result` is not shrunk automatically. If it exceeds the model's limits, the API rejects it with a validation error. Ordinary images, by default, are resized to fit as long as they stay within the API's request limits.